**Why written instructions to Claude Code are usually, but not always, followed**

Text placed in a prompt, in `CLAUDE.md` or in a skill reaches Claude as information to read, and the decision about acting on it rests with the model. Most of the time Claude does what the text says. Stronger wording doesn't turn that tendency into a guarantee, because the model still makes the call. Claude Code instructions that work this way are called non-deterministic.